**Q: I have a Claude Code hook that checks the build. When it's broken, how do I make Claude halt and tell me why? Will Claude know the reason later?**

Have the hook exit 0 and print a JSON object with `continue` set to `false` and a `stopReason`:

```json
{ "continue": false, "stopReason": "Build failed, fix errors before continuing" }
```

Claude ends the current turn after the hook runs. The `stopReason` text, which has no default, is shown to you when `continue` is `false`. It also stays in the conversation, so Claude sees it if the conversation continues. Two limits apply: inside a subagent only that subagent stops, and some events, such as `Notification` and `StopFailure`, discard `continue`. Print only the JSON object to stdout so Claude Code can read it.